A `status` of `failed` on an automatic control in the Compliance API's Security posture response may be the only trace of an attestation that the response omits, and it resembles the automatic check's own result. In other cases the omitted attestation leaves no trace at all. If your SIEM (security information and event management) store also lacks the Activity Feed activity for that attestation, the comparison has nothing to reveal the gap. This kind of missing activity is beyond what the daily Security posture check can find.